`httpx2.MockTransport` is a transport-level fake: a handler function takes an `httpx2.Request` and returns an `httpx2.Response`. Tests for `anthropic` Python SDK 1.x that fake HTTP this way need only their import changed from `httpx` to the `httpx2` fork. The process-wide `httpx2.alias_httpx()` call is unnecessary for them.

```python
import httpx2

def handler(request: httpx2.Request) -> httpx2.Response:
    ...  # return the fake response

http_client = httpx2.Client(transport=httpx2.MockTransport(handler))
```